**Why `legacy`, not `auto`, is the MCP Inspector's default**

`legacy` is the default `protocolEra` in the MCP Inspector because a debugging tool must not probe on its own. The `auto` era starts with a `server/discover` probe to detect servers on the 2026-07-28 revision of MCP. That probe stalls against silent legacy stdio servers and pollutes the recorded transcript. Choosing `auto` or `modern` is therefore a deliberate act, and the Protocol tab shows what the server would have seen from a client behaving the way it was configured.